Every Model Context Protocol (MCP) SDK contains a substantial amount of transport implementation, so a protocol change to transports matters to all of them. Such changes are proposed through the SEP process, and when a transport SEP lands its rollout has to be sequenced. That sequencing is coordinated between two groups: the Transports Working Group and the MCP SDK Working Group.